Marisol runs IT for a county planning office and is about to bring on six new analysts. Before she promises anyone access to Claude, she wants to know how much room is left at each level of access. Her habit so far has been to keep a spreadsheet of who got what, and she suspects it has drifted out of date.

As an organization owner in Claude for Government, Marisol can open the **Seats** page in the organization admin area instead. It is built for owners who need to see how many seats of each tier are available and how many are in use. For every seat tier, it shows how many seats her organization holds and how many of those are currently assigned to users. The page is read-only, so she uses it to check the numbers and makes any changes elsewhere.